Looking for a "dry run" switch, the author of a campsite-reservation bot wants to hand each unrun browser action to the SDK and get back a ready-made "skipped" reply.

Anthropic's example loop for the beta browser toolset, run without the tool runner in the Python or TypeScript SDK, does it another way. A call skipped after an earlier failure never reaches the driver's `browser.tool_result` method (`browser.toolResult` in TypeScript). The loop assembles the `tool_result` block by hand and moves on to the next call. The block has five fields: `type`, `tool_use_id` taken from `call.id`, `toolset_name` taken from `call.toolset_name`, `content`, and `is_error`.

```python
if failed:
    results.append(
        {
            "type": "tool_result",
            "tool_use_id": call.id,
            "toolset_name": call.toolset_name,
            "content": "Not executed: an earlier action in this turn failed.",
            "is_error": True,
        }
    )
    continue
result = browser.tool_result(call)
```

The `continue` keeps the skipped action away from the browser.